Headroom is an eval's ceiling minus its baseline score, and it is one of two yardsticks for the noise floor (the half-width of the paired-difference 95% confidence interval on the target metric). The other yardstick is the smallest improvement that would really be shipped on. Before tuning a Claude API prompt or configuration, place all three numbers side by side. Should the noise floor exceed either yardstick, the eval cannot resolve the decision, and that should be stated plainly, with the numbers, right away.